# Administrative policy in Claude Desktop: changes of 2026-12-01

Claude Desktop v18.19841.1, released on 2026-12-01, adjusted how administrator policy reaches a computer and what it enforces.

On Windows, machine policy lives in `HKLM` and per-user policy lives in `HKCU`. Machine policy can keep per-user policy from applying, and the release added a warning for that situation. The log and the diagnostic report name each setting that isn't applied. An administrator who wants one of those settings to take effect sets it in `HKLM` and then restarts Claude.

MDM profiles changed in scope. A profile made up only of app-behavior keys, such as `disableWslSessions`, began overriding user values only for the keys that it sets and for keys that could undo them. In third-party deployments the same limit applied to server values. Anything else, such as an old proxy, started to apply. Enforcing an app-behavior key therefore requires adding that key to the profile.

For Code sessions, the `allowedWorkspaceFolders` setting lists folders that can carry a `mode`. Where Claude Code managed settings apply, either on the computer or on a Linux or macOS SSH host, the app began refusing changes by Claude's file tools to any folder whose `mode` is `ro`. Setting `mode` to `rw` lets Claude edit the folder.

One new feature arrived with two separate controls. Installing an artifact as an app, with its own window and icon, was added in beta on macOS and Windows. On Enterprise plans an owner must turn it on before people can use it, and IT admins can turn it off on an individual computer with settings in the policy templates. Third-party deployments don't have the feature.